**My app starts Managed Agents sessions, and the agent is managed with the Anthropic Terraform provider. Which values does the app need from Terraform?**

Two values are required for a session: the agent's `id` and the `environment_id`. Expose both as Terraform outputs so that your app can read them.

A session can optionally name three more things:

- the agent's `version`
- the `vault_ids`
- any memory stores to mount, which go in `resources`

Output those from the configuration too if your sessions use them. Sessions aren't resources in the Anthropic Terraform provider, so outputs are how the values reach the code that creates the session.